**I don't want to hand-edit JSON just to allow a command or add a hook. Can Claude make the change for me?**

Yes. Claude Code has a skill called `/update-config [request]` for this. Describe the settings change in your own words, and Claude edits the matching `settings.json` file. Typical requests include allowing a command, setting an environment variable or adding a hook.

```
/update-config allow the npm test command
```

It isn't the tool for every setting. For options such as the theme and the model, use `/config` instead.